A researcher studying fairness in philanthropy wants to hear how a funder itself describes the effect of AI on its selection process. Soomin Syd Kim, Project Director at Brian Impact Foundation, offered this in Anthropic's case study: "Partnering with Anthropic has helped our team of 13 discover a larger number of fellowship applications and review every application more thoroughly." She tied both gains to fairness, saying this "enables us to increase equity in our fellowship application process," and added that it strengthens the foundation's mission to support innovators using technology to make the world a better place. The researcher should cite it as the foundation's own assessment of its work with Claude.